The stopwatch in a food-ordering kiosk's test script starts when a case is queued and stops after the reply has been parsed. One prompt variant happened to hit several transient Claude API errors during its run, and the report now shows it as clearly slower.

That number describes the test rig. When retries are inside the timer, whichever variant met more transient errors looks slower. The model-latency column of an eval should time the final successful request only. Four things stay out of it: client-side retries, backoff sleeps between attempts, local queueing behind a semaphore (the lock that limits concurrent requests), and post-processing. The kiosk developer moves the timer so that it wraps just the request that succeeded. Total wall-clock time can still be recorded in a separate column if it is useful.